**I'm porting a Python prototype that uses `async_mcp_tool` to other languages. What are the equivalents?**

Seven Anthropic SDKs have a client-side helper that converts Model Context Protocol (MCP) tools to Claude API tools for the tool runner, the SDK feature that handles tool execution automatically. The Rust SDK has no such helper.

| Language | Helper | Tool runner |
| --- | --- | --- |
| Python | `async_mcp_tool(tool, mcp_client)` | `client.beta.messages.tool_runner()` |
| TypeScript | `mcpTools(tools, mcpClient)` | `client.beta.messages.toolRunner()` |
| C# | `BetaMcp.ListToolsAsync(mcpClient)` | `client.Beta.Messages.ToolRunner()` |
| Go | `mcp.NewBetaTools(tools, session)` | `client.Beta.Messages.NewToolRunner()` |
| Java | `BetaMcp.mcpTools(tools, mcpClient)` | `client.beta().messages().toolRunner()` |
| PHP | `BetaMcp::tools($tools, $mcp)` | `$client->beta->messages->toolRunner()` |

In Ruby, the helper is `Anthropic::Mcp.tools(tools, mcp_client)`. Mind the arguments as you port: Python takes a single `tool`, C# takes only the client, and the others take `tools` plus a client or session.